Checking whether the database migration finished is the last step in a wine importer's upgrade script for its catalog-writing agent. The script looks for a Job called `cma-server-migrate` and finds nothing. The deployment dates from release 0.15.0.

Self-hosted Claude Managed Agents installs from 0.15.0 or earlier keep their original Kubernetes object names when the server values file has `earlierNames: true`. The script needs the right-hand names:

| Object | Documented name | With `earlierNames: true` |
| --- | --- | --- |
| Server's Deployment and Service | `cma-server` | `cma-onprem` |
| Migration Job | `cma-server-migrate` | `cma-onprem-migrate` |
| Each environment's Job | `cma-server-environment-<name>` | `cma-onprem-environment-<name>` |

Two names stay the same whichever way the setting goes: the `cma-server` namespace and the `cma-server-image` image. The importer's script therefore looks for `cma-onprem-migrate` and leaves its namespace argument alone.